**Q: The Claude API says my `anthropic-beta` header has an unexpected value. So I must have misspelled it, right? If we simply lacked access, I'd expect a 403.**

A misspelling is possible, but the error doesn't prove it. The Claude API returns a 400 `invalid_request_error` both when the `anthropic-beta` value does not exist and when it exists but is not enabled for your organization. The message is identical in the two cases:

```
Unexpected value(s) `<value>` for the `anthropic-beta` header.
```

Here `<value>` stands for what you sent. A beta that your organization isn't enabled for gives a 400, not a 403, so neither the status nor the text separates the causes. Check the spelling first, and if it is exact, check whether the beta is enabled for your organization.